**`/law-student:flashcards [subject]`**

`/law-student:flashcards [subject]` is the flashcard skill in the Law Student Plugin, part of Anthropic's claude-for-legal repository. It can either generate cards or drill the student on them. Cards are organized in Leitner-style buckets, a method that sorts cards by how well the learner recalls them, and the skill uses per-subject markdown. It also has a `--session <n>` mode.

```
/law-student:flashcards [subject]
```